Kwame has a loose Ruby method that fetches storm warnings for a trucking dispatcher, and he wants Claude for Desktop to be able to call it. He is unsure what shape the code has to take.

In the Ruby SDK for the Model Context Protocol (MCP), the `mcp` gem, a tool is a function that the language model can call with user approval, and each tool is written as a class. The class does three things: it subclasses `MCP::Tool`, it describes itself with class-level declarations, and it puts its logic in a class method named `call`.

```ruby
class GetAlerts < MCP::Tool
  tool_name "get_alerts"
  description "Get weather alerts for a US state."

  class << self
    def call(state:, server_context: nil)
      # tool logic goes here
    end
  end
end
```

Kwame's existing logic belongs inside `call`, defined on the class and not on instances.